**Q: Claude Code stopped with "Autocompact is thrashing: the context refilled to the limit...". So the automatic compaction failed?**

It actually succeeded. Compaction summarizes the conversation to reduce the context size, and Claude Code's automatic compaction did that. The problem is what followed: the context filled right back up to the limit, and this happened several times in a row. That repeated refilling is what `Autocompact is thrashing: the context refilled to the limit...` reports.

One cause is a large file or a large tool output. If Claude has been reading an oversized file whole, a good first move is to ask it to read smaller chunks, such as a specific line range or function.